**I've edited video for years and I'm wary of tools that repaint the picture. My understanding is that the HD Video Upscaler plugin leaves the footage, audio and timing alone apart from sharpening. Have I got that right?**

Yes, that matches what the plugin's listing in the Claude marketplace says. HD Video Upscaler runs a video from your MegaScenes library through a Topaz or SeedVR2 upscaler, and the listing describes these as upscalers "that sharpen the existing footage without redrawing it". It also names three properties that are kept: the video's length, its sound and its frame rate. Going by that description, the upscaled clip runs as long as the original, carries the same audio and plays at the same number of frames per second.